"What skills is my legal team using?" is a question a Claude Enterprise admin answers by filtering skill data by group; a filter for product surface is available as well. The data covers all of the organization's skills, which are repeatable workflows, and lists for each its users, what a single use costs, and how many times it has been used. It is found in the Skills view of Analytics, where the table is also exportable as a CSV file.